**Q: Confluence v2: how do I go down a page tree, up a page tree, and get a space's root pages?**

Three endpoints in the Confluence Cloud v2 API cover this, according to the `confluence-api` skill reference in Anthropic's `claude-tag-plugins` repository.

To go down, `GET /api/v2/pages/{id}/descendants` returns a page's descendants. Its `depth` parameter ranges from 1 to 10 and defaults to 2, so set it higher for deeper trees.

To go up, `GET /api/v2/pages/{id}/ancestors` returns the ancestor chain from the root to the parent. The page itself is excluded.

For a space, `GET /api/v2/spaces/{spaceId}/pages` lists its pages. There `depth` is not a number but either `all` or `root`:

```
GET /api/v2/spaces/{spaceId}/pages?depth=root
```